**Q: I wrote a Claude Code skill my whole team should use. Should I send the folder around and have everyone drop it into their home directory?**

There's a simpler route: turn it into a project skill. Place it in `.claude/skills` inside the root directory of your repository and commit it to version control next to the code. From then on, anyone who clones the repo receives the skill automatically, and the entire team works from the same copy. The home directory location, `~/.claude/skills`, is meant for personal skills, which follow one person across their own projects. For something that belongs to everyone working in a repository, the in-repo `.claude/skills` directory is the one to use.